Long conversations and long agent tasks on the Claude API face two problems: they can outgrow the context window, and response quality declines as the history gets longer. Both are addressed by compaction, a beta feature in which Claude summarizes older turns on the server and the summary takes their place. The work then fits within the window, and the context in active use remains small.